**For due-diligence reports I need claims traceable to actual company filings. Did Claude's web search get any better at that?**

Yes. On May 18, 2026, the web search tool on the Claude Platform began returning richer SEC filing data. The improvement made it easier to ground work in primary sources with citations, which is the traceability your reports call for.

Due-diligence workflows were one of three uses named in the announcement, next to financial research agents and earnings analysis. The change concerned SEC filings specifically and arrived through the data that the existing web search tool returned.